**`reach` on a Plugin object**

`reach` classifies how far a Plugin's served version reaches, in the Plugins API for Claude Enterprise organizations (Claude Console organizations and those with HIPAA readiness enabled are not supported). Its values are `remote`, `privileged` and `contained`, or `null` when the version is not classified. `remote` means the version declares an MCP server, a CLI, or something that counts as one. `contained` is the value for a version that qualifies as neither `remote` nor `privileged`.